**Q: Moved my main model to `claude-fable-5-2`, left the advisor on Claude Fable 5.1. Now a 400. Why?**

The advisor tool, which is in beta, requires the advisor to be at least as capable as the executor, the main model that the advisor advises. With Claude Fable 5.2 or Claude Mythos 5.2 as executor, only two advisors qualify: Claude Fable 5.2 and Claude Mythos 5.2. Every other choice, Claude Fable 5.1 and Claude Mythos 5.1 included, gets a 400 `invalid_request_error`. Set `model` in the advisor tool definition to `claude-fable-5-2` or `claude-mythos-5-2`, and ship that in the same change that moves the executor. Apply it in new conversations, since it edits `tools`.